# Worked example: a weather tool for the Messages API in Python

A developer wants `claude-opus-5-6` to look up current weather through the Claude Messages API. The first step is a user-defined tool, written here for the Anthropic Python SDK:

```python
tools = [
    {
        "name": "get_weather",
        "description": "Get the current weather in a given location",
        "input_schema": {
            "type": "object",
            "properties": {
                "location": {
                    "type": "string",
                    "description": "The city and state, e.g. San Francisco, CA",
                },
                "unit": {
                    "type": "string",
                    "enum": ["celsius", "fahrenheit"],
                    "description": "The unit of temperature, either 'celsius' or 'fahrenheit'",
                },
            },
            "required": ["location"],
        },
    }
]
```

`get_weather` is a valid `name` because it matches `^[a-zA-Z0-9_-]{1,128}$`: between 1 and 128 characters, each a letter, digit, underscore or hyphen. The `description` is plain text about the tool. The `input_schema` is JSON Schema, and since `required` lists only `location`, the `unit` string can be left out. When `unit` is present, it must be `celsius` or `fahrenheit`. The optional `input_examples` field is not used here.

The list goes into the top-level `tools` argument of `client.messages.create`. From it the API constructs a special system prompt that instructs the model to use the tools. After an opening line, that prompt holds formatting instructions, then the tool definitions in JSON Schema, then any system prompt the developer supplied, and last the tool configuration.

With the Messages API, the weather result goes back in a `tool_result` block. Managed Agents handles the same tool differently: it is declared on the agent with `type` `"custom"`, and its calls arrive as `agent.custom_tool_use` events.